So that a verify flag travels with a date and not with the surrounding prose, each computed `cancel_by_effective` is tagged `[model calculation — verify against the notice clause]` in the `cancel_by_provenance` field. The unadjusted result of subtracting the notice period from the term end stays visible as `cancel_by_calendar`, and `cancel_by_roll_note` explains any gap, for example "rolled back from Sunday 2026-11-01; verify against contract's business-day definition". This design comes from renewal-tracker, a skill in the commercial-legal plugin of Anthropic's claude-for-legal repository.